**Can the MCP tunnel server cert chain through an intermediate?**

*Our PKI normally signs leaf certs with an intermediate under the root. If I register the root with the tunnel, is that enough?*

It isn't. For MCP tunnels on Claude Platform (research preview), the server certificate that the proxy presents during inner TLS must be signed directly by a CA registered with the tunnel. No intermediate may sit between the two.

The server certificate also needs an `AuthorityKeyIdentifier` extension whose value matches the registered CA's `SubjectKeyIdentifier`. `ExtendedKeyUsage` is conditional: you may leave it out, but when it is present it has to list `serverAuth`. These rules concern certificates from your own PKI, since the setup component's certificates already comply.